**Personal benchmarks in AI Fluency for Scientists (beta)**

AI Fluency for Scientists (beta), a Claude Academy course, recommends that each scientist build a personal benchmark, meaning a repeatable way to measure whether AI is improving at the tasks they care about. The reasoning is that new models come out often and their public scores say little about any one person's work. With the benchmark in hand, you can tell in minutes whether a new model is better at your tasks.